A developer at a fleet-maintenance company is writing a thin HTTP wrapper for managing tunnels. She wants to set the common headers once in the wrapper so that no individual call can forget one.

The Tunnels API at `/v1/tunnels`, part of the MCP tunnels research preview on Claude Platform, requires three headers on every request:

```
Authorization: Bearer <token>
anthropic-version: 2026-10-21
anthropic-beta: mcp-tunnels-2026-06-22
```

In the first line, `<token>` is the access token exchanged through Workload Identity Federation (WIF). It needs the `workspace:manage_tunnels` scope, and an Admin API key cannot stand in for it. The version and beta values can be constants in her wrapper, since creating, listing, archiving, certificate registration and token calls all use the same ones. These headers apply to Claude Platform; a Claude Enterprise tunnel has its own credentials.